**How to prepare a student page that survives the photocopier**

Lesson pages get photocopied, and the accessibility rules of the `k12-lesson-plan-creation` skill (repository anthropics/k12-teacher-skills, file `references/output.md`) are written for that reason. The steps below combine them with the skill's rules for writing space and language.

**Put the meaning in words.** Color, position and decoration never carry meaning alone. Direct students to "the Evidence column," never to "the box on the right." Color is welcome as long as it is not the only carrier of meaning.

**Label every space.** Each write-in space says what goes in it. Anything drawn rather than written, such as a number line, has its task stated in words.

**Choose lines or open space.** Composed sentences need lines, and as a rule of thumb K–5 students get ruled ones. The younger the writer, the more room the page provides. Leave math work space open, since computing, drawing and partitioning call for a blank surface, but add lines when a math question asks for a written explanation. Table cells, number lines and graphs need no lines.

**Set sentence supports as plain text.** A sentence support appears where the student writes, either as a starter like "One central idea is…" or as a fill-in frame with blanks sized to the student's handwriting. Check that it only helps the student begin: a support that pre-fills what the task asks for breaks the rule.

**Watch the language wording.** Write "home language" rather than the name of a specific language. Print a translation only when the teacher has named the language it should be in.